**Some variables in our Claude Code managed settings for Claude for Government are just empty strings. Looks like leftover clutter. Safe to delete?**

Leave them in. These three entries in the `env` block are required, and they must be empty strings:

```json
"ANTHROPIC_CUSTOM_HEADERS": "",
"CLAUDE_CODE_EXTRA_BODY": "",
"CLAUDE_CODE_EXTRA_METADATA": ""
```

The empty value has a purpose. With these variables fixed in managed settings, neither a user's settings file nor a repository's settings file can change them. A fourth required variable, `NODE_EXTRA_CA_CERTS`, may also be empty, but it follows a different rule: it takes the path to your agency's certificate authority bundle when devices need one. This setup is for the Claude Code command-line tool, in early access in Claude for Government.